The watchdog script at a museum digitization project flags a job as "hung" whenever the session reports activity but no worker is doing anything. The job is an agent cataloging thousands of scanned object cards, and the alerts keep turning out to be false.

The project uses dynamic workflows in Claude Managed Agents (beta). The agent writes a workflow, a program that runs many agents in session threads, and each execution of it is a workflow run. While a run is running, the session is expected to stay `running`, even at moments when none of the run's threads is working. That state is normal, so the watchdog should not treat it as a fault.

The state that calls for attention is `idle` with the stop reason `requires_action`. The session goes there when no thread is working and a thread is waiting on the client, so the project's own code has to answer.